**I ran `/code-review ultra 1234` and Claude Code says no GitHub account is connected, but I'm sure I linked one a while ago. What now?**

The same refusal covers both cases: no GitHub account is connected to your Claude account, or the connection expired. A pull request ultrareview clones the repository in the cloud with that account, so you need a working connection. Choose one route:

- Run `/web-setup` in Claude Code to connect your GitHub CLI login to your Claude account.
- Connect an account at https://claude.ai/connect-github.

Allow a minute after connecting, then rerun `/code-review ultra 1234`. In sessions where `/web-setup` isn't available, the error message mentions only the claude.ai link.